`{"name": n, "enabled": False}`, applied to `web_fetch` and `web_search` in `configs`, removes web access from a Claude Managed Agents (beta) agent and leaves the rest of `agent_toolset_20260401` in place. An engineering lead, the agent coordinating a code-change team, passes this to `client.beta.agents.create` in the Python SDK:

```python
tools=[{"type": "agent_toolset_20260401",
        "default_config": {"permission_policy": {"type": "auto"}},
        "configs": [{"name": n, "enabled": False} for n in ("web_fetch", "web_search")]}]
```

A test-writer specialist on the team uses identical `configs`. Its one difference is that `default_config` also states `"enabled": True`.